Four questions decide the feedback on a practice bar essay. Which issues did the student spot, and which were missed? Are the rule statements accurate and complete? Did the student apply the rule to the facts, or merely restate the two? Is the answer readable and organized as IRAC/CRAC or an equivalent structure? These criteria, labeled issue spotting, rule statements, analysis and organization, make up essay grading in the bar-prep-questions skill of the law-student plugin, found in Anthropic's claude-for-legal GitHub repository.